A person doing non-technical knowledge work who wants Claude to reach the local files on their machine and finish tasks on its own can use the Anthropic product built for that purpose, Claude Cowork. Anthropic's short description of it names two things: access to the user's local files and autonomous completion of tasks. Together these supply agentic capabilities for knowledge work that is not technical.